**Q: The signed ceiling in claude-quickstarts' openshell-policy limits my agent's MCP servers and web search too, right?**

No. The ceiling, which states the most network access a kind of agent may hold, does not govern traffic that never enters the OpenShell sandbox. Claude Managed Agents dials MCP servers itself, and web search and web fetch run on Anthropic's side. A self-hosted environment has no allowlist for MCP servers either.

What openshell-policy does instead is refuse such sessions: its `admit` step turns away a session that has any of these unless the session's profile sets `outside_routes`. The timing matters. `admit` looks only when a work item arrives, so a session updated afterwards is caught at the next work item.